**Claude's web search agent quit partway through a price comparison with `pause_turn`. Did I hit a rate limit? Should I back off and start the job over?**

Neither. In the Claude Messages API, `pause_turn` means that the server-side sampling loop, which runs server tools such as web search, used up its iterations. The default is 10 per request. The turn can be finished: add the paused response's `content` to `messages`, unchanged, as an `assistant` message, and send the request again with the same `tools` and no user message after it. When the response has a `container`, pass its ID back too.

```python
messages.append({"role": "assistant", "content": response.content})
```

One exception applies: a request that enables Resumable Messages (beta) continues with its resumption token instead.